# Worked Example: Preparing Claude Code for a Recorded Demo

A developer plans to record a tutorial by running Claude Code in a VS Code terminal. The project has many dotfiles and a gitignored build directory, and she wants file searches on screen to show neither. Her project path contains her OS username. She exports four variables, which last only for that terminal session:

```bash
export CLAUDE_CODE_HIDE_CWD="1"
export CLAUDE_CODE_GLOB_HIDDEN="false"
export CLAUDE_CODE_GLOB_NO_IGNORE="false"
export CLAUDE_CODE_IDE_SKIP_AUTO_INSTALL="1"
claude
```

The first line removes the working directory from the startup logo, which suits recordings and screenshares where the path gives away a username.

The second and third lines change Glob, the file-matching tool that Claude invokes. By default Glob includes dotfiles and gitignored files. `CLAUDE_CODE_GLOB_HIDDEN` set to `false` drops the dotfiles, and `CLAUDE_CODE_GLOB_NO_IGNORE` set to `false` applies the `.gitignore` patterns, which removes the build directory from Glob results.

Both Glob variables have limits. The dotfile variable leaves `ls`, Grep, Read and `@` file autocomplete untouched. The gitignore variable doesn't reach `@` autocomplete either; for that she would use the separate `respectGitignore` setting.

The last line keeps `/ide` from installing the IDE extension during the recording, the same result as setting `autoInstallIdeExtension` to `false`. On a version before v2.1.318 it does more, because those versions install or update the extension when `claude` starts in a VS Code, Cursor or Devin Desktop terminal, and the variable prevents that too.